**Q: The only statement command I see in Anthropic's Finance & Accounting plugin is `/income-statement`, but I believe its skills also cover balance sheets and cash flow. True? And how deep does it go on variances?**

True. The plugin's `financial-statements` skill covers formats for the income statement, the balance sheet and the cash flow statement, with GAAP (generally accepted accounting principles) presentation and flux analysis methodology.

Variances have a skill of their own, `variance-analysis`. It covers variance decomposition techniques, namely price/volume and rate/mix, along with materiality thresholds, narrative generation and waterfall charts.

These are two of the six skills that ship with the Finance & Accounting plugin in Anthropic's anthropics/knowledge-work-plugins repository. Its README says qualified financial professionals should review all outputs before use in financial reporting or regulatory filings.